Judges at a university stock-pitch competition review dozens of reference models built by an agent. Some arrive as several files, and others bury their inputs among the formulas. The developer has been rearranging them manually.

In Claude Managed Agents (beta), an outcome's rubric, the markdown criteria that a grader scores, can specify the structure of the deliverable as well as its content. The Output Quality part of Anthropic's example discounted cash flow (DCF) rubric shows how:

```markdown
## Output Quality
- All figures are in a single .xlsx file with clearly labeled sheets
- Key assumptions are on a separate "Assumptions" sheet
- Sensitivity analysis on WACC and terminal growth rate is included
```

These lines fix the file count and format, name a required sheet, and require a specific analysis. Pass them in the `rubric` of a `user.define_outcome` event.